A lecturer who supervises student software projects is asked by his class how the people who build Claude Code work with it themselves, and why certain features exist. He would like to point them to something that comes from the builders.

Anthropic's on-demand webinar "What We Shipped: Feature Updates, Tips, and Live Q&A with the Claude Code Team" fits the request, because it covers three things. First, the team walks through new Claude Code features and improvements, with context on why they were built and how to adopt them. Second, it offers practical tips and tutorials drawn from what the team calls "the workflows we actually use day to day". Third, there is a live Q&A, in which attendees bring questions and get answers directly from the people building the product. The first two parts address what his students asked.